**401 on the build server, success on my laptop, no key in either place**

*Same C# code, Anthropic SDK, and I never set `ApiKey` or `AuthToken`. I did sign in with the CLI on my laptop. Why do the results differ?*

A 401 error is what the Claude API returns when the client has no credential. Those two properties aren't the only places where a credential can come from, though. The Anthropic C# SDK client can find one from a CLI sign-in or from Workload Identity Federation, so setting `ApiKey` or `AuthToken` is optional. Your laptop's CLI sign-in would explain the success there, and the 401 suggests that the client on the build server finds nothing. Give that machine a credential, either through Workload Identity Federation or by setting `ApiKey` or `AuthToken`.